A podcast producer bought a secondhand pocket computer, tells Claude "it's a Cardputer," and wonders why the model matters enough to be asked about. The m5-onboard skill in the cwc-makers plugin tells Claude to ask whenever a user says "Cardputer" without "Adv". The M5Stack Cardputer and Cardputer-Adv share a form factor and an ESP32-S3 chip, but they take different firmware images, and flashing the wrong one boot-loops the device.

Software can't settle the matter beforehand. The skill's `detect.py` script cannot tell the two apart before the UIFlow firmware is flashed, because both show the same native USB-JTAG VID (vendor ID) and there is no pre-flash I2C probe. The skill therefore calls this "a user-intent question, not a hardware-fingerprint one," and the producer has to say which model she holds.